**Bash tool definition: same token count on Haiku 4.5 and Opus 5.6?**

No, the count depends on the model generation. Including the bash tool in a Claude API request adds a fixed number of input tokens for its definition:

| Model | Additional input tokens |
| --- | --- |
| Claude 4.6 and earlier models | 244 |
| Claude 4.7 and later models, and Claude Mythos Preview | 325 |

Claude Haiku 4.5 (`claude-haiku-4-5-20251001`) falls in the 244-token group, and Claude Opus 5.6 (`claude-opus-5-6`) falls in the 325-token group, a gap of 81 tokens. These figures cover only the definition. The per-model tool use system prompt, which applies whenever any tool is present, is added on top, as are command outputs, error messages and large file contents.